**Choosing a VideoDB Tool for Cutting and Assembling Video**

In the VideoDB plugin for Claude, the right skill or command depends mostly on who chooses the moments.

**The exact times are known.** The video-clips skill cuts a time range, as in "cut 1:10 to 1:40" or "trim the first 30 seconds". The `/clip` command takes the range in mm:ss-mm:ss form.

**The user can name what should be in the result.** The same video-clips skill builds a highlight reel or supercut from the moments that match what the user names. On the command line, a "highlights of ..." phrase replaces the time range:

```
/videodb:clip <YouTube link, URL or m- id> <mm:ss-mm:ss | "highlights of ...">
```

**The plugin should pick.** The vertical-shorts-and-reels skill turns a long video into vertical Shorts, Reels or TikToks and selects the moments itself, whether the best parts, highlights, funniest moments or strongest hooks. The `/shorts` command picks the best moments for the same formats:

```
/videodb:shorts <YouTube link, URL or m- id> [how many, how long, what kind of moments]
```

**The moment has to be located first.** The video-search skill finds a moment or answers a question inside a video, a library or a meeting recording. Its command form is:

```
/videodb:find <YouTube link, URL or m- id> <what to look for, or a question>
```

**Separate pieces need to become one video.** The video-editor skill works on a timeline. It edits a video or assembles one from the user's clips, photos and audio, with requests such as "merge these clips" or "add music and a title".